Container logs name the value to fix when a new pod fails during a Helm rollout of a Claude Enterprise MCP tunnel. Reading `kubectl -n mcp-tunnel logs <pod> -c tunnel-client --previous`, then repeating it with `-c mcp-proxy`, suits a pod in `CrashLoopBackOff`. Reading `kubectl -n mcp-tunnel logs <pod> -c check` suits a pod in `Init:Error` or `Init:CrashLoopBackOff`. In each case, fix the value in the error and apply the change. The exception is a certificate error in the `check` log, which means reviewing what causes `tls handshake failed`.